# Briefing: The Counts Behind the Step 7 Quality Check

**Subject.** Step 7 of Task 5 (Report Assembly) in the initiating-coverage skill, from the equity-research plugin in Anthropic's anthropics/financial-services repository. It is the checklist Claude is told to run on a finished initiation report.

**Overall size.** The report should run 30-50 pages and 10,000-15,000 words, with 25-35 embedded charts and 12-20 tables.

**Required charts.** Four are mandatory:
- Revenue by Product, as a stacked area chart
- Revenue by Geography, as a stacked bar chart
- DCF (discounted cash flow) Sensitivity, as a heatmap
- Valuation Football Field

**Required tables.** Seven are named: the Page 1 financial summary, a full income statement of 40-50 line items, revenue by product (20-30 rows), revenue by geography (15-20 rows), comparable companies with a statistical summary, DCF assumptions, and a scenario comparison. A further 5-13 tables bring the total into the 12-20 range.

**Word targets.** The checklist flags the first two rows as critical.

| Report section | Words |
|---|---|
| Projection Assumptions (critical) | 2,000-3,000 |
| Scenario Analysis (critical) | 1,500-2,000 |
| Financial Analysis | 1,200-1,800 |
| Management Bios | 1,000-1,400 (300-400 per executive, 3-4 executives) |
| Investment Thesis | 800-1,200 |
| Company Description | 800-1,200 |
| Growth Drivers | 800-1,200 |
| Valuation Methodology | 800-1,200 |
| Products & Services | 700-1,000 |
| Risk Assessment | 600-900 |

**Consequence of a miss.** The skill's instruction is blunt: "IF ANY ITEM FAILS, DO NOT DELIVER. Fix before proceeding." A report is ready for delivery only when every item is checked.